A hotel chain mirrors its HR records into its Claude Console organization each night. The script deletes anyone absent from the HR export and overwrites roles to match it. Suppose two of the organization's admins are outside consultants who never appear in that export.

This setup deserves a review. A script that copies members and roles from another system, such as an identity provider or HR software, can remove admins or strip their admin role if its credential is able to manage admins through the Admin API. The requests involved are ordinary ones:

```
POST   /v1/organizations/users/{user_id}   # change role
DELETE /v1/organizations/users/{user_id}   # remove member
```

Credentials with that power are an admin's `ant` CLI sign-in token, subject to any IP allowlist, and API keys under the sensitive-actions exception. If the sync uses one, the developer should check how it handles admins before the next run.